**Why does Anthropic care which address is on my Claude account? The tax line on my receipt seems to depend on something.**

It depends on your billing address. Anthropic uses the billing address on your account to determine how taxes are calculated on your Claude purchases. If the tax on a purchase looks wrong for your location, the billing address is the first thing to check. That address is meant to be the primary place of business receiving the product. Where it comes from varies by plan: on Pro, Max and self-serve Team plans and on self-serve API accounts (usage tiers 1-4) it follows your payment method, while sales-assisted Team plans, Enterprise plans and paid API contracts let you edit it directly.